**Invoiced billing and the Linked billing app lifecycle**

Linked billing is part of Claude Platform OAuth, a beta service on the Claude API. Customers link their organizations to a developer's app, and the app can then send requests that bill those customers. The path from a new app to a live one depends on how the developer's own organization pays Anthropic.

An organization has *invoiced billing* when Anthropic sends it invoices for its API usage and it doesn't buy prepaid credits. The term describes the organization that owns the app.

Invoicing leaves the first stage alone. The app begins with the status **Testing**, and only the people on its **Test users** list can link to it. Each person who links during this stage must set a monthly spend cap of $50 USD or less. The cap limits what the app can bill that customer each month.

After testing, three things differ for an invoiced organization:

1. **Review.** Anthropic doesn't review the app, so publishing makes it live straight away.
2. **Domain and homepage.** The organization proves no domain, and the app can be published without a homepage.
3. **Later changes.** Edits to the live app save with no domain check, no confirmation, and no review.

An organization without invoiced billing takes the longer route: it proves its domain, publishes the app, and waits while Anthropic reviews it. During that wait, the OAuth apps page in the Claude Console shows the app as **In review**. An invoiced organization's app skips that wait and becomes **Active**, the status at which any eligible customer can link.